**Which tools does the Domain for Anything by WeInc plugin expose? Exact names, please.**

The Domain for Anything by WeInc plugin, listed in the Claude marketplace, provides nine tools:

- `connect_my_domain`
- `disconnect_my_domain`
- `import_page`
- `is_my_domain_working`
- `is_this_domain_free`
- `my_domains`
- `my_websites`
- `point_my_domain`
- `publish_website`

As a user you work in chat, making plain requests such as "point acme.com to my Linktree" or asking "is my domain working?". The plugin's purpose is to put a domain you own on something you already use, with secure https and one DNS change. Using it requires a WeInc account.